**Never seen HTTP 529 before. Is it just another name for a 500?**

*Our gateway treats all 5xx responses from Claude Managed Agents as one generic server crash.*

They describe different conditions. On Managed Agents endpoints (beta), HTTP 529 has the error type `overloaded_error` and means the service is temporarily overloaded. The right response is to retry with backoff, meaning you wait between attempts instead of resending immediately.

HTTP 500 has the error type `api_error` and means an internal server error occurred. Your gateway can separate the two by status code or by the inner `error.type` field of the JSON body. Either body also carries a `request_id`, which you should include if you report the failure to Anthropic.